A landscape architect returns to a park redesign after six weeks on other projects. Before asking Claude to help draft the next phase, she wants the earlier choices about planting and paths, and her own working preferences, back on the table.

The CoSens plugin for Claude has a skill for this moment, called recall. As the Claude marketplace listing puts it, the skill's job is to "Retrieve durable project, user, and decision context from cosens before substantial work." Three kinds of context are named there: about the project, about the user, and about decisions. The timing is part of the instruction too, since retrieval comes before substantial work begins. For her, recall is the step ahead of the drafting, drawing on whatever lasting context about the park has been stored in cosens.